**Is Enterprise Frontier Safeguards approval a simple yes/no flag on the user profile?**

It's a two-level object. The `programs.efs` field has an overall `status` of `pending`, `active`, or `rejected`, plus a `features` object that says what the Enterprise Frontier Safeguards (EFS) approval covers. Each feature has its own `status`, either `active` or `inactive`. An approved profile, retrieved with `GET /v1/user_profiles/{id}`, shows this:

```json
{
  "status": "active",
  "features": {
    "data_retention_exemption": { "status": "active" },
    "cmek": { "status": "active" },
    "storage": { "status": "active" },
    "human_review_exemption": { "status": "active" }
  }
}
```

The two levels use different value sets, so a boolean loses information. In the Claude API reference, the object appears as `user_profile_efs_program` on `user_profiles`.